**`commands/deploy.md` (plugin-dev example)**

`commands/deploy.md` is an example Claude Code plugin command in the plugin-dev command-development skill from Anthropic's claude-plugins-official repository. Before its instructions, it injects live context using inline bash, a `!` followed by a command in backticks:

```markdown
Current git state: !`git rev-parse --short HEAD`

Build info: !`cat package.json | grep -E '(name|version)'`
```

A seven-step checklist comes next. It says to validate configuration settings, build the application for the environment in `$1`, run pre-deployment tests, deploy to the target environment, run smoke tests, verify deployment success and update the deployment log.